# Rolling out an LLM gateway for Claude Code: an overview

An LLM gateway sits between Claude Code and a model provider and forwards requests upstream. Rolling one out across an organization is an administrator's job with four parts: configure the gateway to forward what Claude Code sends, issue developer credentials, distribute the configuration through managed settings, and verify the result. The work begins from a gateway product that is already deployed. For deploying or operating the product itself, follow its vendor's documentation.

## What must exist first

Three prerequisites have to be in place:

1. **The gateway.** It runs on your infrastructure, serves HTTPS at the exact address developers will receive (an address that redirects to it does not qualify), and routes Claude model names to your provider.
2. **A provider credential.** The gateway forwards with this credential. If the upstream is the Anthropic API, it is an API key from the Claude Console. If the upstream is Amazon Bedrock, Google Cloud's Agent Platform, or Microsoft Foundry, it is a set of cloud credentials with model access.
3. **A delivery channel for settings files.** MDM or configuration management are examples of ways to place those files on developer machines.

## The sequence

The rollout has five steps, and each one has a checkpoint:

1. Confirm that the gateway routes your models.
2. Issue each developer a credential.
3. Test Claude Code against the gateway.
4. Distribute the base URL and credentials.
5. Verify from a developer machine.

Testing comes before distribution in this order, so Claude Code has already run through the gateway by the time the base URL and credentials go out to developers.